Nadia supports internal tooling at a hotel chain. Her new scheduled error report is not working, and she wants to tell whether the company's login rules are the cause. She set up the Sentry triage quickstart for Claude Managed Agents from anthropics/claude-quickstarts, which connects to Sentry's hosted MCP server with an OAuth token bound to the user who approved it.

When an organization rejects that user-bound token, the quickstart's README names three symptoms. The session may show `mcp_authentication_failed_error`. A 403 from Sentry may appear inside the MCP tool results. Or the `mcp-oauth-validate` probe may return an `invalid` verdict.

The third can show up during setup, since `oauth_setup.py` runs the probe right after saving the credential. Nadia can repeat the probe herself:

```bash
ant beta:vaults:credentials mcp-oauth-validate \
  --vault-id <vault-id> --credential-id <credential-id>
```